A legal team that receives an MSA from a counterparty and wants every clause checked against its own playbook can do that work in Claude Cowork. The output is a green, yellow or red mark for each clause, together with redlines ready to return to the other side. Claude Academy teaches this as its contract redlining use case, a Legal workflow that takes about 15 minutes.